A new name for an API key in the Claude API can be anywhere from 1 to 500 in length, which rules out an empty string and anything longer than 500. Null is also an accepted value, and the field can be left out of the request altogether. These constraints (`minLength: 1`, `maxLength: 500`) belong to the `name` body parameter of Update API Key, the endpoint at `POST /v1/organizations/api_keys/{api_key_id}`.